**Block order in a Claude API message**

Block order is the sequence of content blocks in a message's `content` list, and it matters when a Claude API request includes a file. The image block or document (PDF) block belongs ahead of the text block. Claude tends to give better answers when the image or PDF comes first. In this Python list, `uploaded.id` is the file ID of an image stored with the Files API:

```python
content = [
    {
        "type": "image",
        "source": {"type": "file", "file_id": uploaded.id},
    },
    {"type": "text", "text": "How many birds are in this picture?"},
]
```